The tree size has no field of its own in the reply from `GET /v1/compliance/transparency_log/inclusion` on the beta Access Transparency transparency log. It sits inside `checkpoint`, the latest signed checkpoint, against which the proof is verified. Sibling hashes arrive base64-encoded in `hashes`, ordered from the leaf up to the root, and the requested position returns as `leaf_index`. In abbreviated form:

```json
{
  "type": "transparency_log_inclusion_proof",
  "leaf_index": 41,
  "hashes": ["...", "..."],
  "checkpoint": "..."
}
```

The `type` is always `transparency_log_inclusion_proof`.